**Is `error.to_string().contains("timed out")` fine for spotting timeouts from Claude in Rust? It passed my tests.**

Passing tests doesn't make it safe. With the Claude API Rust SDK (beta), never branch on the wording of an error message. The SDK returns a typed error, `CallError`, and its variant tells you what happened: `CallError::Timeout` for a timeout, `CallError::Api` for an error from the API. Inside an API error, `kind()` returns an `ApiErrorKind` that names the category, such as `ApiErrorKind::RateLimit`. Print the message for people to read, and make decisions on the types:

```rust
use anthropic::CallError;

match client.messages().create(params).await {
    Ok(message) => println!("{}", message.text()),
    Err(CallError::Timeout(error)) => eprintln!("Timed out: {error}"),
    Err(error) => return Err(error.into()),
}
```